From check-in and breakfast at 08:30 Japan Standard Time to the end of the closing reception at 18:00, the day's program was split among three kinds of venue: the Founder stage, the Builder stage and workshops. At 10:00, for instance, the Founder stage hosted "Building AI-native across industries with NTT, Mizuho and Mercari" while the Builder stage hosted "What happens when domain experts can finally build." That was the schedule for Code w/ Claude 2026 Tokyo.